**Q: My understanding is that with Ploy in Claude I steer the work from the chat and decide when to publish. Do I have that right?**

Yes, that matches how Ploy's Claude marketplace listing describes the flow. With Ploy, an AI marketing platform offered as a Claude plugin, you start a task, check its progress, and give Ploy feedback directly in your conversation. After that you review the results and publish site updates or growth workflows when you're ready. For example, you might start a task to update a page, check on it, send feedback in the chat, look over what Ploy produced, and then publish the change.